A parent organization on Claude Enterprise can read Plugin shares in one of its child organizations through the Claude Plugins API. It needs a key created for all of the parent's linked organizations, with the `read:org_audit` or `read:compliance_org_data` scope. Naming an organization outside the parent's children produces a 404, as does naming one that lacks the Plugins API, while a value that is neither a UUID nor an `org_`-prefixed ID produces a 400. The child is named in `organization_id`, a query parameter of List Plugin Shares (`GET /v1/organizations/plugins/{plugin_id}/shares`).